`domain` on the Recharts YAxis needs an explicit value when chart data is negative or log scaled, according to the graphing skill in the claude-tag-data-viz plugin. The reason is that Recharts y domains default to starting at zero. The skill's interactive HTML template, where `e` is `React.createElement` and `R` is `window.Recharts`, creates the axis with no props, so it passes no `domain`:

```js
e(R.XAxis, { dataKey: "x" }), e(R.YAxis, null),
```